The `list()` method on `client.beta.organization.claude_tag.bundles` in the Python SDK returns an organization's Bundles, Claude Tag's named sets of access for Claude in Slack, with the newest first. Looping over the result with `for` fetches more pages as they are needed.

```python
client = anthropic.Anthropic()

bundles = client.beta.organization.claude_tag.bundles.list()

for bundle in bundles:
    print(f"{bundle.id}: {bundle.display_name}")
```

In the raw paginated response, `data` holds the Bundles and `next_page` sits beside it, as in `"next_page": null`. The Claude Tag API is in beta, for Claude Enterprise organizations only.